**Keeping agent definitions in a repository**

A team on Claude Platform may want its agents, environments, skills, memory stores, and deployments defined in files that live in its repository. The `ant` CLI supports this resources-as-code approach from version 1.30.0, released September 3, 2026. Once every resource has a file describing it, one command prints a plan for you to approve, and it both creates resources and updates them from those files. That command is:

```bash
ant apply
```